**Q: We ruled out the ZDR explanation for a customer's `inactive` feature. Trouble is, we don't have an Anthropic account team. Where do we go?**

Contact the Anthropic sales team at https://claude.com/contact-sales.

For a platform that offers Enterprise Frontier Safeguards (EFS), a feature covered by a customer's approval, such as `storage`, can stay `inactive`. The cause to check is a mark made while the platform had only the zero data retention (ZDR) terms, which has its own fix. You've eliminated that one. For any other cause, a platform asks its Anthropic account team, and the sales team is the contact for platforms that have no account team.